Hour-long debugging sessions are normal for a coding assistant that one team hosts on Claude Platform on AWS. They want earlier back-and-forth condensed, yet Claude's reasoning about the current bug should carry forward.

Compaction with preserved thinking addresses this. The API summarizes older messages into a compaction block, and the thinking blocks in turns that follow it can stay valid when the feature's conditions hold.

Claude Platform on AWS supports it in beta, through the Messages API, on seven models: Claude Fable 5.2, Claude Fable 5.1, Claude Opus 5.6, Claude Opus 5.5, Claude Sonnet 5.6, Claude Sonnet 5.5, and Claude Haiku 5.5. Compared with the Claude API's nine, only the two Claude Mythos models are missing. The team picks from the seven, adds the `compact-2026-09-04` beta header, and sends the kept turns unchanged right after the block.